**Why would a longer cache lifetime matter more for Message Batches API jobs? I'm fairly new to this and only know the default.**

It comes down to how long batches take. The default prompt cache has a minimum lifetime, or TTL, of 5 minutes, and Anthropic also offers a 1-hour cache. It's common for batch requests to take between 5 minutes and 1 hour to complete, so the 1-hour cache is typically the better choice for improving cache hits.

Two caveats apply. Hits in the Message Batches API remain best-effort with either lifetime, because requests can be processed concurrently and in any order. Writes also cost more: 1-hour cache writes are 2x the base input token price, while 5-minute writes are 25 percent above it.